An administrator who wants Web Fetch blocked for one domain, and who manages Claude Desktop on third-party (3P) through the Enterprise Admin Console or the in-app configuration window, uses a JSON import of the whole configuration. The imported `disabledBuiltinTools` list carries the `WebFetch(domain:...)` entries. Begin from the current configuration when working in the console, since the import overwrites what is there. Choosing `WebFetch` in the tool picker is no substitute: the picker has no place for a site, so that choice takes Web Fetch away for all sites.